Someone writing a Claude Code mod (a plugin with a hooks module) may need to run measurements safely, show a report in terminals of different widths, and wait for a person before a tool runs. Passing paths as arguments to `$.process.run` keeps their contents from running as shell. A `Pane` can carry the report, with the `AbovePrompt` band as the fallback for narrow terminals. A held `tool.call` can end in `{ deny }` plus a reason that Claude can act on. All three patterns appear in Blast Radius.